**`handle_editor_tool(tool_call)` in Python**

`handle_editor_tool` is an example of a function that a developer writes to process Claude's text editor tool calls. It takes a `tool_use` block from a Messages API response, reads `command` and `path` from the block's `input` with empty strings as defaults, and dispatches with `match`. Each `pass` is a placeholder for your own file logic.

```python
def handle_editor_tool(tool_call):
    input_params = tool_call.input
    command = input_params.get("command", "")
    file_path = input_params.get("path", "")

    match command:
        case "view":
            # Read and return file contents
            pass
        case "str_replace":
            # Replace text in file
            pass
        case "create":
            # Create new file
            pass
        case "insert":
            # Insert text at location
            pass
```